**The Resource Template data type in MCP**

A resource template definition in the Model Context Protocol (MCP), specification version 2026-07-28, includes `uriTemplate` and `name`. The `uriTemplate` value is an RFC 6570 URI template used to construct resource URIs. The optional fields are `title`, `description`, `icons`, `mimeType` and `annotations`.

```json
{
  "uriTemplate": "file:///{path}",
  "name": "Project Files",
  "title": "📁 Project Files",
  "description": "Access files in the project directory",
  "mimeType": "application/octet-stream"
}
```

One condition applies to `mimeType`: it is only included if all resources matching the template have the same type.